**Record-sourced values for risky steps**

Record-sourced values are the payees, addresses and URLs that a Claude API application takes from its own data when carrying out a risky step such as a refund, payment or deploy. The application doesn't use such a value straight from Claude's tool call. There are two ways to arrange this. The tool can accept an ID, which the code uses to look the value up. Alternatively, the code can check the value against a list that the application keeps. This is part of enforcing risky steps in code when an agent uses async tools.